# Troubleshooting: reading a `claude_code.api_error` event in Claude Code telemetry

**Symptom.** Your OpenTelemetry backend shows a `claude_code.api_error` event from Claude Code, and you need to know whether retries ran out and whether the session kept going.

**What the event means.** Claude Code retries failed API requests internally. It emits one `claude_code.api_error` event, and only after it gives up, so the event is itself the terminal signal for that request. The `attempt` attribute records how many attempts were made.

**Check the retry limit.** `CLAUDE_CODE_MAX_RETRIES` defaults to 10 and is capped at 15. When `CLAUDE_CODE_RETRY_WATCHDOG` is set, the default is higher and no cap applies.

**Interpret `attempt`.** For a request that used up all its retries on a transient error, `attempt` is at most one more than the effective limit, which makes 11 with the defaults. A smaller number doesn't rule out exhaustion. The counter starts again from `1` each time Claude Code re-issues the request after a streaming failure, so a low `attempt` can still belong to a request whose retries ran out.

**Decide whether the session recovered or stalled.** Look for a completed request after the error:

1. Group events by `session.id`.
2. Find the main conversation's requests by `query_source`. The value starts with `repl_main_thread` in an interactive terminal session, and it is `sdk` in a `claude -p` or Agent SDK session.
3. Count the session as recovered if the main conversation has a later `api_request` event with no `request_status`.

A later `api_request` event that carries `request_status` doesn't count toward recovery.